`thinking` is the TypeScript Agent SDK option that controls Claude's thinking, or reasoning, behavior. Its value is a `ThinkingConfig` object. For supported models the default is `{ type: 'adaptive' }`, so a `query()` call to such a model that leaves the option out uses that setting. The older `maxThinkingTokens` option is deprecated in favor of `thinking`.

```typescript
import { query } from "@anthropic-ai/claude-agent-sdk";

const result = query({
  prompt: "Find the cause of this bug",
  options: { thinking: { type: "adaptive" } },
});
```